One federation issuer, `https://accounts.google.com`, serves Cloud Run, Compute Engine (GCE), Cloud Functions, App Engine and GKE with Workload Identity alike. In Workload Identity Federation for the Claude API, an issuer identifies who signs the identity tokens, and Google signs them under this URL on all five surfaces. Distinguishing one Google Cloud workload from another is the job of federation rules, which match token claims, so extra issuers are not the way to do it.